**Code review: a cleanup job that archives old Managed Agents agents**

The change under review adds a nightly job for a product built on Claude Managed Agents. It calls `GET /v1/agents` to list agents (stored, versioned configurations that sessions reference by ID) and sends `POST /v1/agents/{id}/archive` for any that look stale. The author's goal is to stop an old system prompt from being used.

**Comment 1: archiving can't be reversed.** Agents have neither an unarchive nor a delete operation, so archived is the terminal state. An automated sweep that catches a production agent leaves no way back. Please remove the archive call from routine cleanup.

**Comment 2: running sessions won't reveal the mistake.** An archived agent turns read-only. Existing sessions continue, while new ones can no longer reference it, so the failure appears at the next session creation.

**Comment 3: use update and version selection instead.** The agent API offers create (`POST /v1/agents`), list, get (`GET /v1/agents/{id}`), update (`POST /v1/agents/{id}`) and archive. Fix the prompt with an update, then choose a version per session. In the Python SDK:

```python
# Latest version
session = client.beta.sessions.create(
    agent=agent.id,
    environment_id=environment_id,
)

# Pinned to an integer version
session = client.beta.sessions.create(
    agent={"type": "agent", "id": agent.id, "version": agent.version},
    environment_id=environment_id,
)
```

Callers that pass the string ID pick up the updated prompt in their new sessions. Callers that pass the object stay on the version they name.